**Q: Besides the agent itself, what does a company walk away with after going through Anthropic's idea-to-production process?**

Anthropic's forward deployed engineering (FDE) team argues that a repeatable process is as valuable an output as the agent, and it counts the production agent as just one output. The others it lists are:

- Use case prioritization checkpoints
- MCP servers
- Agent runtime
- Eval suite
- Acceptance criteria framework
- Runbooks
- A team that has been through the loop once and has a deeper understanding of the agent build methodology

The list appears in Abby Sticha's December 7, 2026 article "How Anthropic's engineers turn ideas into AI agents."